**Scope and authority: two separate questions for a Claude Admin API token**

A Claude Console organization singles out certain Admin API requests as *sensitive actions*. A request earns that label if it can alter who has access, weaken the organization's protections, or move its data. The expected credential is an access token, which is short-lived, so a leaked one does limited harm.

*Which scope does the token need?* For almost every sensitive action, `org:admin`. One pair of requests shows the exception. Both set encryption keys or buckets for Claude Models on Google Cloud (Google managed). The project-level request, `POST /v1/organizations/providers/google/projects/{project_number}/data_controls`, uses `org:admin`. The version for a single user profile, `POST /v1/user_profiles/{user_profile_id}/providers/google/data_controls`, sits outside `/v1/organizations` and needs `user:developer` or `workspace:developer` instead.

*May the credential act on admins?* This is decided separately. Managing admins covers inviting an admin, granting a member the admin role, and changing or removing an admin. The answer depends on the kind of credential:

- A token obtained by signing in with the `ant` CLI may manage admins when the person who signed in is an admin. With IP allowlisting on, the token must be used from an address on the list.
- A token issued by a federation rule may not, even when it has `org:admin`.
- An API key may only after an admin turns on the exception for API keys, the setting **Allow API keys to perform sensitive actions**. If it is a personal key or a service account key, the account linked to it must be an admin as well.

Holding `org:admin` therefore settles the first question for most requests and leaves the second open. A federated token has the right scope for `POST /v1/organizations/invites`, yet it cannot use that request to invite an admin.